**Q: Everyone tells me tool schemas are what bloat an agent's prompt. Is there a real measurement of tools versus system prompt?**

The Claude Cookbook's Cost Optimization guide (August 9, 2026) has one, and in that case the tools were the smaller part. Its example is a claims-adjuster agent for Acme Insurance, a fictional auto insurer, built on the Claude API in Python. The static prefix, meaning system prompt plus tool definitions, measured 13,027 tokens with `client.messages.count_tokens`.

The system prompt ran to 30,395 characters because the full underwriting manual, about 12K tokens, was embedded in it. All 12 tool definitions together came to only 3,342 characters of JSON. Those figures describe that one agent, so count your own prefix before deciding which part to trim.